Equitable access, privacy and security, and transparency are three pledges made to universities and colleges. Transparency here means honestly sharing what Claude can and can't do, while equitable access means working with institutions so that all students, whatever their background, can reach AI-enhanced education. The company making these pledges believes AI will change education fundamentally for the better only when educators and higher education institutions lead. Together the three form Anthropic's stated commitment to responsible AI in higher education.